`ant beta:worker run` and `EnvironmentWorker(...).handle_item()` are the two entrypoint choices for a per-session container in a Claude Managed Agents self-hosted environment, meaning a container an orchestrator starts for one claimed work item. The first is an `ant` CLI command. The second is the SDK method (`handleItem()` in TypeScript, `HandleItem()` in Go) that services one already-claimed item without polling. If the session attaches memory stores, `handle_item()` is required, because the CLI worker does not mount them. In Python, with IDs and secret read from the container's environment variables:

```python
await client.beta.environments.work.worker(workdir="/workspace").handle_item()
```